`otelHeadersHelper` is a Claude Code setting that runs your own command to generate the headers sent with OpenTelemetry exports over `http/protobuf` or `http/json`. It is meant for telemetry backends whose tokens rotate. Claude Code runs the command at startup and periodically after that, and it expects the command to print a JSON object of string header values on stdout.

```json
{
  "otelHeadersHelper": "/bin/generate_otel_headers.sh"
}
```